**Q: If I add a marketplace allowlist today, plugins that people already installed in Claude Code keep working, right? I assumed it only checks new installs.**

That assumption is wrong. Claude Code applies the managed `strictKnownMarketplaces` allowlist and `blockedMarketplaces` blocklist at two points. The first is before anything downloads: when a user adds a marketplace (a catalog of plugins), and on every install, update, refresh, and auto-update. The second is session start, when Claude Code checks installed marketplace plugins again.

An installed plugin that a list stops won't load, and `/plugin` shows an error such as one of these:

```text
Marketplace "<name>" is not in the allowed marketplace list
Marketplace "<name>" is blocked by enterprise policy
```

Before rollout, make sure the allowlist includes the source of every marketplace your users should keep.